**Over a hundred thousand characters from one aging request**

A few hundred customers are enough to break a QuickBooks aging request that has no narrowing arguments. The AR (accounts receivable) aging summary for a mid-size ledger runs to well over a hundred thousand characters, which exceeds the tool output limit and leaves no usable result. Such a failure is described as normal on any real book rather than rare. The claim is made in the data sources reference of the report-builder skill, part of Anthropic's small-business plugin.